Ingrid designs book covers and keeps her rules about AI in scattered places: a note on her phone, an old email to a publisher, a few habits she has never written down. She would like one document that states how she uses AI, and she wonders whether a course would leave her with one.

The Claude Academy course "AI Fluency for Creative Work" ends with that document. Its culminating artifact is a personal AI use policy. The final lesson assembles the policy from four things the learner has already built during the course: the articulation, the lens analyses, the decision memo and the role map. The mapping of AI touchpoints to roles (No AI, Consultant, Tool Builder, Co-Creator, Medium) happens in Lesson 7, "AI roles as Delegation outcomes," just before the final lesson. Ingrid should keep all four pieces as she works through the course, since the policy draws on each.